`disable-model-invocation` marks a Claude Code skill so that an attempt by Claude to invoke it is refused. Version 2.1.222 improved that refusal. Claude is now told to ask the user to run the skill, instead of replicating the skill's workflow on its own.